Google managed is the Claude service on Google Cloud in which Google operates Claude models as part of Agent Platform. You have it if your code uses the Python SDK client `AnthropicVertex`, if your request URLs use an Agent Platform host such as `aiplatform.googleapis.com`, or if you have Claude models on the Model Garden page of the Google Cloud console. It has its own setup guide, "Set up Claude on Google Cloud (Google managed)", and the steps for the Anthropic managed service don't apply to it.